**`main()` for the Managed Agents session tool runner, line by line**

```python
import asyncio
from anthropic import AsyncAnthropic

async def main() -> None:
    client = AsyncAnthropic()
    runner = client.beta.sessions.events.tool_runner(session.id, tools=[run_tests], max_idle=None)
    async with asyncio.TaskGroup() as group:
        running = group.create_task(runner.until_done())
        await follow_session(client)
        running.cancel()

asyncio.run(main())
```

This `main()` creates the async client, builds a runner for an existing Claude Managed Agents session, and schedules `runner.until_done()` as a task. It then awaits `follow_session`, an event loop that you write yourself, and cancels the runner afterwards. `run_tests` is your async function for the agent's custom tool. Python 3.11 is the minimum version, since `asyncio.TaskGroup` requires it.